**Deciding who may let Claude act on web pages**

Some Enterprise teams benefit from having Claude browse web pages and take actions on them for the user through a browser extension, and others may not need that. A custom role settles the question for the groups assigned to it. The capability to turn on or off is Claude in Chrome, named after the extension. No role can grant the extension when an Owner or Primary Owner has disabled it for the entire organization.